Remote Control, which lets you continue a local Claude Code session from a phone or browser, needs a claude.ai login on a Pro, Max, Ultra, Team, or Enterprise plan and doesn't support API keys. Run `/remote-control` while signed out and you see `Remote Control requires a claude.ai subscription.` or `/remote-control requires a claude.ai subscription.` From `claude remote-control`, the signed-out text is `You must be logged in to use Remote Control. Remote Control is only available with claude.ai subscriptions.` A different credential overriding your login leads to the same family of errors. Running `claude auth login` in your shell is the fix, along with removing any credential the message names.